An IT administrator at a logistics firm, Jorge, keeps hearing that staff can't invite a freight partner to their Claude artifacts by email. A friend at a smaller company says it worked for her immediately.

The plans differ. On Claude Team and Enterprise plans, email invitations to outsiders (beta) need "Email invitations outside your organization" to be on in Organization settings > Artifacts. It's on by default on Team plans and off on Enterprise plans. Jorge's firm is on Enterprise, and his friend's is on Team. Users who don't see the option should ask an Owner or Primary Owner.

Enterprise has a narrower alternative: an Owner can turn on "Email invitations within your parent organization," which allows invitations only to colleagues in the company's other organizations. That wouldn't cover the freight partner, who needs the broader setting.